Every night, a craft brewery's operations engineer exports the configuration behind the company's stock-ordering agent so that it can be rebuilt from scratch. The export lists the stored logins, but none of the actual keys or tokens appear in it, and the engineer suspects a bug in the script.

The script is fine. The logins live in a Claude Managed Agents vault, a store whose credentials Anthropic manages on the developer's behalf, and the secret fields supplied to it are write-only. Five fields behave this way: `token`, `access_token`, `refresh_token`, `client_secret` and `secret_value`. The application can send them in, and no API response ever returns them.

A backup assembled from API responses therefore cannot restore a vault's secrets. To rebuild, the brewery has to supply the values again from wherever it holds them or from the services that issued them.